**How to Produce a Redline Table and Negotiation Brief in Claude Cowork**

These steps prepare a vendor renewal in Claude Cowork, from linking data sources to running the prompt.

1. **Connect your tools.** Go to Customize → Connectors in Cowork. Connectors let Cowork work directly with your systems, and you stay in control of permissions and access.

2. **Pick the connectors for the job.**
   - Google Drive pulls the signed agreement, the renewal PDF and the comparable quotes from the procurement folder.
   - Brex pulls your current spend with the vendor, so the negotiation opens with the real number instead of list price.
   - Slack is optional. It pulls stakeholder asks and pain points from the vendor channel, so the brief covers what the business actually wants.

3. **Gather the files in one working folder.** Place four inputs together: the current agreement, the renewal proposal, your usage export and the comparable quotes. A folder such as `Procurement / Northwind-renewal-2026` serves as the working folder in Cowork's chat bar.

4. **Paste the prompt.**

```
Compare the current agreement to the renewal proposal and summarize every material change as a redline table (clause, current, proposed, our position). Then write the negotiation brief: our leverage, their likely pushback, three asks ranked by value, and the walk-away line. Keep it to one page I can take into the call.
```

5. **Collect the results.** Cowork diffs the two contracts inside the working folder. It writes the redline table, which lists each material change between the two versions, and the negotiation brief back into that same folder, next to the files you supplied.